**Credentials and the Claude for Manufacturing `onboarding` skill**

The `onboarding` skill, which sets up the Claude for Manufacturing plugin for a plant, never accepts credentials through chat. If a token, password or API key is pasted into the conversation, the skill tells Claude to refuse it, never repeat it, and tell the user to rotate it. This differs from commercial rates such as a labor rate, which can be typed in chat and enter the approval draft unless already set in the environment.